Runners who use a marathon training app see a live feed titled "everything your coach said". The feed is built from one kind of event, on the belief that every word the agent writes arrives that way.

The event is `agent.message` in Claude Managed Agents (beta). The team plans to enable async tools, so that the agent keeps working and responds to messages while slow calls, such as route lookups, run from short scripts that it writes. In a session created with `async_tools` set to `{"type": "enabled"}`, a client shouldn't expect an `agent.message` for all of the agent's text. The event still occurs, for example when the agent replies to a `user.message`, but logic that depends on it for completeness has to change. The feed can't be advertised as a full transcript on the strength of that event.